Requests that worked before November 30, 2026 and returned errors afterward may match one of two Claude API changes. If the request carries `speed: "fast"` and targets `claude-opus-4-8`, the cause is the removal of fast mode for Claude Opus 4.8. If it names `claude-sonnet-4-5-20250929` or `claude-sonnet-4-5`, the cause is the retirement of Claude Sonnet 4.5, whose recommended successor was Claude Sonnet 5.5. Platforms other than the Claude API have their retirement dates under Model deprecations.